For an event-ticketing site's attendee Q&A, a developer stores a severity number, the broken rules and a reason for each question. She is unsure which of those values Claude should always send and which may be missing.

Anthropic's Python content moderation example `assess_risk_level` settles it in the prompt, which defines risk levels from 0 (No risk) to 3 (High risk) and ends:

```text
Respond with ONLY a JSON object, using the format below:
{
  "risk_level": <Numerical field denoting the risk level>,
  "categories": [Comma-separated list of violated categories],
  "explanation": <Optional. Only include if risk level is greater than 0>
}
Do not include markdown formatting or code fences in your response.
```

The parsing matches that format, with `assessment` as the loaded JSON reply:

```python
risk_level = assessment["risk_level"]
violated_categories = assessment["categories"]
explanation = assessment.get("explanation")
```

The numeric `"risk_level"` and the `"categories"` list are read directly. `"explanation"` is requested only above level 0, so the code fetches it with `.get`.